**Q: I figured session logging for Zoom Cobrowse was an SDK call. Is `logCobrowseSession` part of Zoom's SDK?**

It isn't. In the partner-built Zoom plugin's customer support co-browsing guide (`anthropics/knowledge-work-plugins`), it is an app-side function that writes each cobrowse session to the app's own database:

```javascript
function logCobrowseSession(caseId, userId, role) {
  const log = {
    caseId,
    userId,
    role: role === 1 ? 'customer' : 'agent',
    timestamp: new Date(),
    sessionType: 'cobrowse'
  };
  
  database.sessions.insert(log);
}
```

Each record holds the case ID, the user ID, the role, a timestamp and `sessionType: 'cobrowse'`. A role of 1 is stored as `'customer'`, and any other value becomes `'agent'`. The guide's authentication server calls this function when it issues a token from `/cobrowse-token`.